A workshop participant checking an agent's output wants to know whether its tables of sold-out items and outstanding orders have the right columns. The reference is the template in the `weekly-report` skill of StockPilot, the inventory project in Anthropic's anthropics/cwc-workshops repository:

```markdown
## Stockouts (on_hand = 0)
| SKU | Product | Warehouse | Days out |

## Open POs
| PO | SKU | Qty | Supplier | ETA |
```

The Stockouts table covers items whose on-hand quantity is zero and has four columns: SKU, Product, Warehouse and Days out. The Open POs table covers purchase orders that are still open and has five: PO, SKU, Qty, Supplier and ETA. The template notes that the Open POs rows come from `/mnt/user/sinks/purchase_orders.jsonl`. He can compare the generated headers against these two lines directly.